**Q: Our code review checklist hasn't changed in ages. Does Ramp keep its review criteria fixed as well, for consistency?**

No. Austin Ray, Staff Software Engineer at Ramp, said in an Office Hours conversation with Boris Cherny of Anthropic that part of scaling agents at Ramp is changing what its reviewers look for over time. His reasoning was that as models get smarter, they stop making certain classes of mistakes. Once a class of mistake has gone away, Ray said, "it's not worth spending your reviewer tokens on that anymore." He raised the point in response to Cherny's question about how Ramp thinks about cost controls and code quality as it scales its agent systems.